**Q: I've inherited a copy of the Text-to-SQL cookbook's evaluation folder from claude-cookbooks. Where is it decided which model, prompts and test cases get used?**

Those choices are made in `promptfooconfig.yaml`. The evaluation README of the Text-to-SQL with Claude cookbook, in Anthropic's claude-cookbooks GitHub repository, calls that Promptfoo configuration file "the heart of our evaluation setup". It defines four sections:

- **Prompts** are imported from the `prompts.py` file and are designed to test various aspects of language model performance.
- **Providers** configures which Claude model or models are used.
- **Tests** defines the test cases, which specify the inputs and expected outputs for the evaluations.
- **Output** specifies the format and location of the evaluation results.

To change the Claude model under evaluation, for instance, you would edit the Providers section.